`client.beta.agents.create(...)` is the Python call that registers an agent with Claude Managed Agents (beta). You make it once, and the server then persists the agent and versions it. For a project coming from the Claude Agent SDK, it takes over the job of `ClaudeAgentOptions(...)` (`options` in TypeScript), which SDK code constructs for every run. The CLI equivalent is `ant beta:agents create`, and the HTTP equivalent is `POST /v1/agents`.

```python
from anthropic import Anthropic

client = Anthropic()

agent = client.beta.agents.create(
    name="weather-agent",
    model="claude-opus-5-6",
    system="You are a concise weather assistant.",
    tools=[{"type": "agent_toolset_20260401"}],
)
```